**Which namespaces do the tracing classes come from?**

*PHP newcomer here. The example I have uses `Sdk`, `TracerProvider` and a few others with the `use` lines cut off. What belongs at the top for console tracing of Claude calls?*

A console OpenTelemetry setup with the Anthropic PHP SDK needs six imports:

```php
use Anthropic\Client;
use OpenTelemetry\API\Trace\Propagation\TraceContextPropagator;
use OpenTelemetry\SDK\Sdk;
use OpenTelemetry\SDK\Trace\SpanExporter\ConsoleSpanExporterFactory;
use OpenTelemetry\SDK\Trace\SpanProcessor\SimpleSpanProcessor;
use OpenTelemetry\SDK\Trace\TracerProvider;
```

Only `Client`, which calls the Claude API, comes from the `Anthropic` namespace. Four classes live under `OpenTelemetry\SDK`: `Sdk`, `ConsoleSpanExporterFactory`, `SimpleSpanProcessor` and `TracerProvider`. The odd one out is `TraceContextPropagator`, which is under `OpenTelemetry\API` rather than `OpenTelemetry\SDK`. Note the letter case as well: the namespace segment is `SDK`, while the class name is `Sdk`.